After each upload, a weather analytics firm's pipeline asserts that the version it reads back equals the string in the manifest. The upload succeeds, but the assertion fails on tags like `v1.4.0`.

The Claude Enterprise Plugins API cleans the declared `version` before reporting it as `manifest_version`. One leading `v` or `V` is removed, so `"v1.4.0"` reads `"1.4.0"`. The field is `null` in these cases:

- What remains does not start with a digit, as with `"latest"`.
- It runs past 64 characters.
- It has characters other than ASCII letters, digits, `.`, `+`, and `-`.
- The version's `version` was not recorded, or none is declared.

No upload is refused because of its `version`, and `manifest_version` is not unique. The pipeline should track builds by their `pluginver_` version IDs and treat the label as display text.